**Travelers engineering teams: reported changes in output**

Travelers teams have changed their coding output in three ways, Anthropic's case study of the company reports. They are writing more code, they are committing code more frequently, and they are merging code into Travelers' environment faster. The case study, "Deepening risk expertise through AI," describes these changes in its account of impact, which covers the use of Claude and Claude Code.